**How to set the required response headers for a Zoom App in Express**

Zoom's security review requires a set of OWASP HTTP headers on all responses from a Zoom App, according to the Zoom Apps security guide in the partner-built Zoom plugin (anthropics/knowledge-work-plugins).

**Step 1: Know the five headers.**

| Header | Required value | Purpose |
|---|---|---|
| `Strict-Transport-Security` | `max-age=31536000` | Force HTTPS for 1 year |
| `X-Content-Type-Options` | `nosniff` | Prevent MIME type sniffing |
| `Content-Security-Policy` | `frame-ancestors 'self' zoom.us *.zoom.us` | Allow Zoom to embed the app |
| `Referrer-Policy` | `same-origin` | Limit referrer info |
| `X-Frame-Options` | `ALLOW-FROM zoom.us` | Legacy frame control |

**Step 2: Add middleware.** The guide's Express example registers a function with `app.use`, calls `res.setHeader` for each header and then calls `next()`:

```javascript
app.use((req, res, next) => {
  res.setHeader('Strict-Transport-Security', 'max-age=31536000');
  res.setHeader('X-Content-Type-Options', 'nosniff');
  res.setHeader('Content-Security-Policy',
    "frame-ancestors 'self' zoom.us *.zoom.us"
  );
  res.setHeader('Referrer-Policy', 'same-origin');
  next();
});
```

**Step 3: Compare the code with the table.** This middleware sets four headers: `Strict-Transport-Security`, `X-Content-Type-Options`, `Content-Security-Policy` and `Referrer-Policy`. The fifth, `X-Frame-Options` with the value `ALLOW-FROM zoom.us`, is on the required list even though the example does not set it.

**Step 4: Check the Content Security Policy (CSP) line.** Its `frame-ancestors` directive is the setting that lets Zoom's embedded browser load the app. Leaving it out causes the browser to block the frame. The value lists `'self'`, `zoom.us` and `*.zoom.us`, and the example wraps it in double quotes because `'self'` carries single quotes of its own.